**Changing one session's tools while leaving the agent alone**

Sometimes a single Claude Managed Agents session needs a different permission policy, another domain filter on a web tool, or an extra MCP server, while the saved agent should stay as it is. No new agent version is required for this. A session update to `agent.tools` or `agent.mcp_servers` makes the change for that session only and does not apply to the underlying agent. The feature is in beta under the header `managed-agents-2026-04-01`.